A local copy of every file that Claude's code execution wrote, each named after its id, takes two loops in Go. The first walks the Messages API response and appends each `output.FileID` to a slice. The second downloads each id with the Anthropic Go SDK's `client.Files.Download`, creates the target with `os.Create(id)`, streams the body across with `io.Copy`, and closes both ends.

```go
var fileIDs []string
for _, block := range response.Content {
    switch b := block.AsAny().(type) {
    case anthropic.BashCodeExecutionToolResultBlock:
        if b.Content.Type == "bash_code_execution_result" {
            for _, output := range b.Content.Content {
                fileIDs = append(fileIDs, output.FileID)
            }
        }
    case anthropic.CodeExecutionToolResultBlock:
        for _, output := range b.Content.Content {
            fileIDs = append(fileIDs, output.FileID)
        }
    }
}

for _, id := range fileIDs {
    file, err := client.Files.Download(ctx, id, anthropic.FileDownloadParams{})
    if err != nil {
        log.Fatal(err)
    }
    out, err := os.Create(id)
    if err != nil {
        log.Fatal(err)
    }
    if _, err := io.Copy(out, file.Body); err != nil {
        log.Fatal(err)
    }
    file.Body.Close()
    if err := out.Close(); err != nil {
        log.Fatal(err)
    }
}
```